**What exactly am I supposed to return from a `tool.check` hook in my Claude Code mod? And if I return allow, does that always win?**

To decide the call yourself, return your own object, such as `{ decision: 'allow' }` or `{ decision: 'deny', reason }`. An `ask` decision is possible too. To leave things alone, return what `await next(e)` gave you, which is Claude Code's own decision.

```javascript
on('tool.check', { tool: 'Bash' }, async ($, e, next) => {
  const decided = await next(e)
  if (!e.input.command?.includes('git push')) return decided
  return { decision: 'deny', reason: 'No pushes from this session' }
})
```

An `allow` doesn't always win. In plan mode, for a call that isn't read-only, such as a file edit, the hook can tighten the decision from `next(e)` but can't loosen it. There are also permission rules and `PreToolUse` hook decisions that a hook's `allow` can't replace.